**The `order` parameter of List Events**

`order` is an optional query parameter on List Events, the Claude API's beta endpoint for reading Managed Agents session events. It sets the sort direction of the results and accepts two values, `"asc"` and `"desc"`. Sorting is based on each event's `processed_at` timestamp. The default is `asc`, which is chronological order.

```
GET /v1/sessions/{session_id}/events?order=desc
```